The `schemars` crate derives a tool's JSON schema from a Rust type and its doc comments, so users of the Anthropic Rust SDK (beta) don't write the schema by hand. `Tool::for_type::<GetWeather>("get_weather")` builds the tool from that type, `description()` describes it, and `add_tool()` puts it on the Claude API request.

```rust
#[derive(serde::Deserialize, schemars::JsonSchema)]
struct GetWeather {
    /// The city to look up
    city: String,
}

let tool = Tool::for_type::<GetWeather>("get_weather").description("Get the weather in a city");
let params = MessageCreateParams::builder()
    .model(Model::ClaudeOpus5_6)
    .max_tokens(1024)
    .add_tool(tool)
    .messages([question])
    .build();
```